**Sonnet 5.6 does computer use on Azure-hosted Foundry, so Opus 5.6 does too, right?**

*Same version number, so I assumed they'd ship together.*

They don't match. Microsoft Foundry (hosted on Azure) lists Claude Sonnet 5.6 for the computer use tool but not Claude Opus 5.6. It has the shortest list of any platform, with seven models available through the Messages API: Claude Opus 5.5, 5 and 4.8; Claude Sonnet 5.6, 5.5 and 5; and Claude Haiku 5.5. No Claude Fable or Claude Mythos model is included.

Microsoft Foundry (hosted on Anthropic) is different: it lists Claude Opus 5.6 along with Claude Fable 5.2, 5.1 and 5 and Claude Mythos 5.2, 5.1 and 5. On the Azure-hosted option, Claude Opus 5.5 is the newest Opus listed.